**Q: If I flip the computer-use-best-practices demo over to Anthropic's hosted computer tool to get the safety classifiers, the clicks and screenshots still run on my own machine, correct?**

Correct. In the computer-use-best-practices demo from anthropics/claude-quickstarts, hosted mode changes only the *declaration* of the `computer` tool, meaning how it is described to the API. That declaration is what brings in the API's computer-use safety classifiers. `computer_batch`, `browser`, `bash` and the remaining tools stay explicitly defined, and every tool still executes locally. You enable it with `cfg.use_hosted_computer_tool = True` or the matching environment variable:

```bash
CU_USE_HOSTED_COMPUTER_TOOL=true python -m computer_use "open TextEdit and type hello world"
```

Since the agent keeps full control of your mouse, keyboard and screen, the README's advice to run it inside a disposable macOS VM still applies.